**Q: What should a production moderation system built around Claude guarantee? Short list, please.**

The Claude Cookbook guide "Content policy enforcement with Claude" names three requirements:

1. **Repeatability.** Identical inputs lead to identical decisions.
2. **An evidence trail.** A decision shows the rule, the assertion that was checked, and the expected value against the actual one.
3. **Versioned rule artifacts.** Rules can be diffed between versions and replayed.

Asking a model for a verdict from a pasted policy falls short on each point: runs can disagree, explanations are generated prose, and a policy change is an unreviewable prompt edit. The guide meets the requirements by compiling the policy into JSON rules and leaving the verdict to a rule engine that never calls a model.